Finance at a moving-quote comparison site wants a cost estimate before a new Google Cloud Storage bucket is created for Anthropic to use. The developer needs to know whether the choice of location belongs in the spreadsheet.

It does, under network transfer. For customer-owned storage, a feature of Enterprise Frontier Safeguards (beta), Anthropic reads and writes the bucket from `us-east5` and recommends that region for this reason. Other choices are permitted if they appear in the **Google Cloud region** list of the Claude Console's **Connect storage** dialog, but a bucket outside `us-east5` can affect the site's network transfer costs.

The setting decides where Google Cloud stores the bucket's objects. It changes neither where model inference runs nor where Anthropic processes the site's data, so the estimate shouldn't assume that either one follows the bucket.